# Ordered failover in the Claude apps gateway

The Claude apps gateway sends inference to *upstreams*, the providers listed under `upstreams` in `gateway.yaml`. Listing several gives failover across regions, accounts, or providers. The gateway works down the list in order and moves to the next entry when it gets a response that fails over. When two or more entries share a provider, each must set a distinct `name:`.

Order matters most during an outage. While an upstream is down, each request that reaches it still tries it and waits for the failure before continuing down the list.

How long a request can wait for a response to start depends on the provider. For `provider: anthropic` upstreams, the limit is `timeouts.upstream_ttfb_ms`, a time-to-first-byte setting whose default is 120 seconds. Other providers get up to one hour. On gateway v2.1.295 or later, setting `timeouts.upstream_ttfb_ms` shortens that hour for streaming requests. Non-streaming model requests to those providers wait up to one hour whether or not the setting is present.

Which entries take part depends on the model. An upstream that has neither a `models` list nor a `groups` list is tried in order for built-in Claude models. The `upstream_model:` map in the `models:` block, which assigns a model ID to each upstream, may have no entry for it, and the gateway then uses the provider's default ID. Where the provider has a default ID for a built-in model, the map therefore decides which ID is sent and has no say in whether the upstream is tried.

Failover also has a contractual effect. Moving a request between cloud providers, or to the direct Anthropic API, changes which agreement, geography, and other terms govern it.